The four non-admin roles in a Claude Console organization on Claude Platform each grant a narrow set of permissions:

- `user`: use playground, and nothing more.
- `claude_code_user`: use playground and Claude Code.
- `developer`: use playground and manage API keys.
- `billing`: use playground and manage billing details.

This list is specific to Claude Console. Claude Enterprise organizations have a different set of roles, which includes owners and a primary owner.